**If my permission hook rewrites a command while approving it, does the rewritten command still run inside Claude Code's sandbox?**

Yes, as of Claude Code 2.1.326, provided the original command was checked as sandboxed. The change covers commands rewritten during approval by a permission hook or by an SDK host, meaning an application that runs Claude Code through the SDK. The rewritten version stays in the sandbox. An approver that wants otherwise can add this field:

```
dangerouslyDisableSandbox: true
```

Version 2.1.326 also made a related sandbox change to the `claude mcp serve` command, which since that release ignores the `sandbox.excludedCommands` setting.